The launch video for Claude Fable was edited end-to-end using Claude Code, according to Thariq Shihipar, a member of technical staff at Anthropic. Writing in his July 6, 2026 field guide to Claude Fable 5, he said of the work, "This was a new domain for me and I'm by no means an expert." He uses the project to show how his techniques for finding unknowns, the gaps between his instructions and the real task, come together.